File checks for inference hooks in Claude Enterprise are off by default for existing inference hook customers. Inference hooks connect Claude to an organization's data security tools, and file checks let those tools allow or deny attached files. Sending file content is a separate setting, which means an organization can check Microsoft Purview sensitivity labels without sending the file itself.